**Q: Do POST bodies and responses go to Anthropic when Claude Tag traffic passes through a self-hosted Agent Proxy?**

Today they aren't in the check, the request description that the proxy (public beta, for self-hosted environments) sends Anthropic before forwarding. Request and response bodies pass directly between the proxy and the host.

There are two exceptions. GitHub traffic that the proxy relays to Anthropic includes bodies. And when the host is Anthropic's, such as one the proxy allows by default, the request reaches Anthropic or the provider that serves the site, body included. For example, a third-party provider serves `code.claude.com/docs` and `claude.com/docs`. Separately, what Claude reads and writes in a session reaches Anthropic, such as in the session's transcript.